**Cell and peak filters before PeakVI training**

More than 500 in `n_genes_by_counts` for a cell, and at least 10 cells for a peak: those thresholds follow `sc.pp.calculate_qc_metrics`, with the peak filter applied through `sc.pp.filter_genes(adata, min_cells=10)`. The counts are then made binary with `(adata.X > 0).astype(np.float32)`. Selection of the most accessible peaks happens only if the matrix holds more than `n_top_peaks` of them:

```python
if adata.n_vars > n_top_peaks:
    peak_accessibility = np.array(adata.X.sum(axis=0)).flatten()
    top_peaks = np.argsort(peak_accessibility)[-n_top_peaks:]
    adata = adata[:, top_peaks].copy()
```

These steps open the scATAC-seq function `analyze_scatac` in the PeakVI reference of the scvi-tools skill, within Anthropic's bio-research plugin.